# Code review: a `prewarm()` helper for containerized sessions

This change uses the alpha `prewarm()` function of the TypeScript Agent SDK (v0.3.282 or later) to start a spare Claude Code process, which `claim()` later binds to a session. The custom `spawnClaudeCodeProcess` runs Claude Code in a container.

```typescript
import { prewarm } from "@anthropic-ai/claude-agent-sdk";

const spare = await prewarm({
  options: { resume, spawnClaudeCodeProcess },
});

const claimedQuery = spare.claim({
  prompt: "What files are here?",
  options: { cwd: "/path/to/project", mcpServers },
});
```

**1. Remove `resume`.** A spare has no session yet, so the `prewarm()` promise rejects when `options` asks for `resume`, `continue`, or `forkSession`.

**2. Add `options.cwd` to the `prewarm()` call.** Without it, the spare waits in a private temporary directory under the Claude Code config directory, and that directory is created on our machine rather than in the container. Whenever `spawnClaudeCodeProcess` runs Claude Code in a container or on another machine, pass a `cwd` that exists there.

**3. Move `mcpServers` up.** A claim can't change it. The same goes for options such as `hooks`, `canUseTool`, `settingSources`, and `plugins`, which retain their `prewarm()` values. Sessions needing different values call for a separate spare per set of values.

**4. Handle rejection.** The signature is `prewarm(params?: { options?: Options; initializeTimeoutMs?: number }): Promise<SpareProcess>`. It resolves when the spare is ready to claim and rejects with a timeout error if initialization outlasts `initializeTimeoutMs`, which defaults to `60000` milliseconds.

Revised setup:

```typescript
let spare;
try {
  spare = await prewarm({
    options: {
      spawnClaudeCodeProcess,
      mcpServers,
      cwd: "/path/that/exists/in/container",
    },
  });
} catch (error) {
  console.error(`Prewarm failed: ${error}`);
}
```